**Which clock goes in the incident channel?**

Writes to a cycling-route planner's bucket began failing at noon on Tuesday. The incident lead posts "three days to fix" in the channel, and that number is too generous.

For customer-owned storage in Enterprise Frontier Safeguards (EFS, in beta), which keeps a workspace's Sealed Safety Data in your own bucket, Anthropic retries a failed write. Two deadlines run from the time of the request. The one to work against is about 46 hours: restore the bucket by then, and keep each workspace on it, or the data can be lost. For Tuesday's noon requests, that is around 10 a.m. Thursday.

By about 72 hours, Anthropic stops retrying and deletes the data. It doesn't go to Anthropic-managed storage, and nobody can recover it.